Three failures cancel a Claude Code marketplace fetch or plugin archive download before it happens: a token-minting command that returns a non-zero exit code, one that takes longer than 10 seconds, and one whose output is not a JSON object with string values. The command in question is the `headersHelper`, which produces the HTTP headers for that request. A script that prints a bare token instead of an object such as `{"Authorization": "Bearer ..."}` triggers the third case, and the request it was supposed to authenticate is not made.